**The `roots` client capability in MCP 2026-07-28 (deprecated)**

`roots` is an optional field of `ClientCapabilities`, the Model Context Protocol (MCP) interface for capabilities a client may support. Its presence means that the client supports listing roots. An empty object declares minimum baseline support:

```json
{ "roots": {} }
```

The field is deprecated as of protocol version 2026-07-28 (SEP-2577). It remains in the specification for at least twelve months and is covered by the deprecated features registry.